# Review: a draft runbook for Claude Code's agent view

The draft covers the peek panel in agent view (`claude agents`, research preview), opened with `Space` on a background session's row.

```text
1. Any slash command sent to a working session runs immediately.
2. Reply /stop to halt any row.
3. If a reply fails, ignore it; it is resent on restart.
4. "hook output invalid:" means the request is over.
5. Safe mode rows must be fixed.
```

**Line 1.** Only `/model`, `/effort`, `/rename` and `/usage` run right away on a working session. Other commands wait until the turn ends, including those that are instant at a session's own prompt, and ordinary replies join the message queue without interrupting the response.

**Line 2.** A reply of exactly `/stop` does stop a working or waiting session at once. Add the exception: a shell job gets `/stop` in its command's terminal as typed input.

**Line 3.** Read the error, which says whether the reply was saved. Only a saved reply becomes the next prompt when you restart the session. Anything prefixed with `!` or `/` is never saved and must be resent.

**Line 4.** That text, with the hook event and validation error, appears before the pending request when a `PermissionRequest` or `PreToolUse` hook returned output Claude Code can't validate. Other hook failures are reported as the hook having failed. The session keeps waiting on the same request.

**Line 5.** The line `safe mode · customizations are off` follows from launching with `claude --bg --safe-mode`, and it can stay that way. To continue with customizations on, run these in your shell:

```bash
claude stop <id>
claude --resume
```